Exact hosts belong in a ceiling because, with OpenShell 0.1.2, a rule naming one host under a wildcard-host ceiling rule comes back `exceeds_boundary` and agentpolicy rejects it. A rule with `protocol: tcp` or no protocol, covering only host, port and binary, is decided, but exceeds a REST ceiling rule. Enforced REST rules (`protocol: rest`, `enforcement: enforce`) with an `access` preset or method-and-path `rules` are decided too, and agentpolicy goes by the verdict. In the openshell-policy quickstart of anthropics/claude-quickstarts, CI keeps these prover answers pinned by running `tests/test_real_prover.py`.